**I'm porting a workspace update call to Claude Platform on AWS. The workspace ID is already in the URL, so surely no header mentions a workspace?**

On AWS one does. The Update Workspace example for Claude Platform on AWS puts `$WORKSPACE_ID` in the path, `/v1/organizations/workspaces/$WORKSPACE_ID`, and also sends this header:

```bash
-H "anthropic-workspace-id: $ANTHROPIC_AWS_WORKSPACE_ID"
```

Two different variables are in play: `$WORKSPACE_ID` fills the `workspace_id` path parameter, while `$ANTHROPIC_AWS_WORKSPACE_ID` fills the header. A ported script could easily miss this line, because neither the `api.anthropic.com` example nor the Google Cloud (Anthropic managed) example of Update Workspace includes `anthropic-workspace-id`. Of the three examples, only the AWS one sends it, alongside its AWS SigV4 signing options.